A CI pipeline, a container or a server calls the Claude API with no person signing in, and its `ant` commands need a different method from a developer's laptop. The interactive `ant auth login` flow suits development on a machine you use yourself. For non-interactive workloads, the method to choose instead is Workload Identity Federation.